Which agreements govern an OAuth app that bills customers for Claude usage? The underlying service, Claude Platform OAuth, is a Beta Service covered by the Service Specific Terms and by whatever agreement the developer has with Anthropic, the Commercial Terms of Service being one example. App creation in the Claude Console adds an explicit acceptance: ticking a checkbox on the organization's behalf before clicking **Continue**. The text agreed to there, found at anthropic.com/legal/linked-billing-terms, is the Linked Billing Beta Terms.